**New to Claude Code here. I want Claude to know how our project is laid out and what it does. Should I put all that in a custom output style?**

Put it in CLAUDE.md. In Claude Code, CLAUDE.md is the feature intended for what Claude should know about your project. An output style serves another purpose: it sets Claude's role, tone and response format for every response in a session. A description of your project's layout therefore belongs in CLAUDE.md, while a preference such as shorter answers or an explanation with each change is the kind of thing an output style handles.